A true-crime podcast studio drafts episode scripts with `claude-fable-5-2`, and its cloud account is on Vertex AI. Now and then a draft stops because Claude declined for safety reasons, and the developer wants another model to pick the request up automatically.

The Claude API has a beta request parameter, `fallbacks`, that re-runs a declined request on a fallback model inside the same call. The studio cannot use it, since server-side `fallbacks` is unavailable on Vertex AI, Amazon Bedrock and Microsoft Foundry. Anthropic's docs do not list it for Claude Platform on AWS either.

On all four platforms the route is client-side. The developer registers `BetaRefusalFallbackMiddleware` on the Python SDK client and leaves `fallbacks` out of the request. Some handling has to be added, because fallback is opt-in: without it, a refused request simply stops with `stop_reason` set to `"refusal"`.